Setup is a prerequisite for attaching a Bundle, Claude Tag's named set of access, to a Slack channel or workspace. The Claude Tag API gives an ID only to channels and workspaces that are set up, and an attach request has to send that ID. The attach request is no substitute for this step, because attaching never sets a channel up. The API is in beta and available to Claude Enterprise organizations only.